`org_user_invite_re_sent` appears in the Claude Compliance API activity feed (GET `/v1/compliance/activities`) when an organization user invite was re-sent. Its object is named `OrgUserInviteReSent`. It defines three invite fields, each an optional string or null: `invited_email` is the address the invite was re-sent to, `invited_role` is the role the invited user will receive on joining, and `invited_seat_tier` is the seat tier that user will receive on joining.